**Slack's identifiers for a Claude Tag channel under another workspace**

A workspace identifier such as `T0123ABCD`, which starts with `T`, and a channel identifier such as `C0456EFGH`, which starts with `C` or `G`, are Slack's own values. The Anthropic Terraform provider (public beta) uses such a pair, as `workspace_id` and `channel_id`, to identify a Claude Tag channel under another workspace when it reports the settings level a value comes from. Both strings are read-only and sit in the `slack` block of the `slack_grid_channel` level in the `anthropic_beta_claude_tag_slack_channel` data source, for example:

```
sources.environment_id.slack_grid_channel.slack
sources.instructions.slack_grid_channel.slack
```